An internal IT helpdesk bot seems to remember which conversations moved to a backup model. A curious teammate asks the developer whether the Claude API keeps the chat text to manage that.

It doesn't. The mechanism is sticky routing in server-side fallback (beta, header `server-side-fallback-2026-07-01`), which sends later requests that set `fallbacks` to the fallback model that already answered. What gets stored is a hash of the conversation's start along with the model's ID. The content itself is not stored.

Two configurations record nothing at all: zero data retention (ZDR) and customer-managed encryption keys. Requests under either one have no sticky routing. If the helpdesk bot ran under ZDR or with customer-managed keys, its developer couldn't count on follow-up turns skipping the requested model after a fallback, and should read the answering model from each response.